**Briefing: where numbers may come from in the S&P Global tear-sheet skill**

**Subject.** The partner-built S&P Global plugin in Anthropic's anthropics/financial-services repository includes a skill that generates tear sheets, meaning short company profiles in Word format. Ten Data Integrity Rules in that skill take precedence over all its other instructions.

**Permitted origin.** Rule 1 makes the S&P Global tools the sole source of financial data. Claude is told not to patch holes with training knowledge, which may be stale or wrong. Under Rule 2, anything not found is marked "N/A" or "Not disclosed" so that no row disappears silently.

**Returned versus computed.** If the tools supply a pre-computed field such as net debt, EBITDA or FCF (free cash flow), that value is used directly. Manual computation is reserved for fields the tools do not return, which reduces discrepancies. Multiple tear sheets on the same company draw on one set of retrieved values, so net debt, revenue, EBITDA, margins and growth rates match exactly.

**Storage.** Retrieved data is written to intermediate files. A separate critical rule declares those files, and not memory of the earlier conversation, the single source of truth for every number, and Claude reads from them when generating the DOCX.

**Time labels.** The fiscal year end or reporting period is noted, with no assumption that it follows the calendar year. Market data such as stock prices and market cap gets an "as of" date. FY2023 revenue and LTM (last twelve months) EBITDA would be labeled distinctly.

**People.** The skill states that no S&P Global tool returns executive or management data. Management names, titles and biographical details therefore stay out, and any management section in a template is dropped whole. Institutional holders, insider % and PE sponsor details are allowed only when the tools return them, under the gate "data permitting."